**I've built a few agent frontends. If I fork the CopilotKit finance assistant quickstart, I expect the repo holds its own hand-written code for translating Managed Agents to AG-UI. True?**

No. In `managed-agents/copilot-kit-ag-ui`, part of `anthropics/claude-quickstarts`, the logic that translates between Claude Managed Agents and AG-UI sits in the upstream npm package `@ag-ui/claude-managed-agents`. The quickstart's own code does two things. It wires that adapter into a self-hosted CopilotKit runtime, and it renders the visual tools. When the agent wants to show numbers, it renders interactive charts inline in the conversation, such as payoff timelines, growth projections, budget breakdowns and scenario comparisons. The project's `CLAUDE.md` contains the architecture diagram, a map of where the interesting code is, and the design notes.